**One blocked host, two different symptoms**

A host that a Claude Managed Agents cloud environment does not permit shows up in two ways under `limited` networking, following the change of October 7, 2026. In a search, results from that host are simply missing, since `web_search` omits them. An empty `allowed_hosts` list takes this to the limit, with no search results and no fetched pages from either tool. In a fetch, the agent is told explicitly: a `web_fetch` call to a host outside `allowed_hosts` comes back with the error result `url_not_allowed`.